A customer of a concert ticketing site writes, "My friend can't come, what do I do with her seat?" The site's support chatbot, built on Claude, explains how to change a seating preference. The customer wanted to transfer a ticket. The developer suspects such misreadings happen elsewhere but has no count.

The measure for this is query comprehension accuracy: how accurately Claude interprets customer inquiries across various topics. To get the number, the developer pulls a sample of conversations and reviews each one, asking whether Claude correctly read the customer's intent, the critical next steps, and what a successful resolution would look like. The seat conversation would be marked wrong on intent. The share of correctly interpreted conversations is compared with the suggested goal, which is 95 percent or higher.